**Deny rules and hooks when more developers come under a gateway policy**

Deny rules and hooks that live in a developer's MDM policy or `managed-settings.json` can stop applying when the Claude apps gateway starts delivering settings to that developer, because Claude Code's default is then to disregard most keys from those local sources. An administrator who writes a new gateway policy should therefore carry the needed settings over into it. The situation arises when widening the gateway's check for non-Claude Code programs, which covers nobody except developers matched by a policy with Claude Code settings. That check is the one enabled by `require_loaded_settings: true`.